`thinking={"type": "adaptive"}` is how a Python SDK request to the Claude API selects adaptive thinking. When real requests use it, the prompt cache pre-warm (a `max_tokens: 0` call that writes the cache in advance) should repeat that `thinking` value along with their `effort` value, so that the warmed entry matches. The values here are examples, and `SYSTEM_PROMPT` is the shared prompt:

```python
client.messages.create(
    model="claude-opus-5-6",
    max_tokens=0,
    thinking={"type": "adaptive"},
    output_config={"effort": "high"},
    system=[{
        "type": "text",
        "text": SYSTEM_PROMPT,
        "cache_control": {"type": "ephemeral"},
    }],
    messages=[{"role": "user", "content": "warmup"}],
)
```